**I added the tool search tool to my Python request, yet all my tools still seem to load at the start. What did I miss?**

Each tool needs to be marked as deferred. In the Claude API, a tool without `defer_loading` goes into Claude's context immediately, even when tool search is enabled. Add the flag next to `name`, `description` and `input_schema`:

```python
{
    "name": "search_files",
    "description": "Search through files in the workspace",
    "input_schema": {
        "type": "object",
        "properties": {"query": {"type": "string"}},
        "required": ["query"],
    },
    "defer_loading": True,
}
```

In raw JSON the flag is `"defer_loading": true`. A tool marked this way loads only when Claude discovers it through a search. Leave the flag off the tool search tool itself. Tool search works on Claude 4.5 and later models.